**Q: I've been stuffing JSON into the text output of my Claude Agent SDK custom tool. Is there a proper field for machine-readable results?**

There is. Set `structuredContent` on the object your handler returns. It is an optional field holding a JSON object that represents the result as machine-readable data. It doesn't replace `content`, which stays required. The two are returned alongside each other, as in this TypeScript return value:

```typescript
return {
  content: [{ type: "text", text: "Temperature: 61°F" }],
  structuredContent: { temperature: 61, unit: "fahrenheit" }
};
```

The keys inside `structuredContent` here are just this tool's own data. If your tool has no need for a JSON result, leave the field off.